**Matching a `localhost` redirect URI**

An identity provider's registered redirect URI for Claude Desktop on 3P gateway sign-in may read `http://localhost:<port>/callback` instead of using the loopback address `127.0.0.1`. Only in that situation should an administrator select `localhost` for the `redirectHost` attribute of `inferenceGatewayOidc`. The attribute's only other allowed value is `127.0.0.1`. The parent key is deprecated in favor of `inferenceIdpOidc`, and no end date has been set.

```json
"inferenceGatewayOidc": {
  "clientId": "<client-id>",
  "issuer": "<issuer>",
  "redirectHost": "localhost"
}
```